**Self-test: Inference hooks configuration details**

Inference hooks route items such as prompts to an organization's AI security server for an allow or deny verdict. Answer each question before reading on.

**1. Which claude.ai roles can configure the feature?**
**Owner** and **Primary owner**, in Claude Enterprise organizations only. They hold `organization:manage`; the **Admin** role lacks it.

**2. Which custom header names are acceptable: `X_Team_Key`, `webhook-token`, `X-Anthropic-Team`, `X-Team-Key`?**
Only the last. Names use standard HTTP token characters with `-` in place of `_`. The `webhook-*` signature headers and the `X-Anthropic-*` prefix are reserved, as are framing headers (`Host`, `Content-*`), client-address headers such as `X-Forwarded-*`, and proxy and cookie headers. Values must be printable ASCII.

**3. Five headers are saved and one value must change. How many values do you type?**
All five. Values are write-only: encrypted, with just the names visible after saving. The same retyping is needed before **Test connection** and after an endpoint URL change, which clears stored values to keep credentials away from the new destination. The ceiling is 16 headers.

**4. The endpoint's hostname resolves to a private address. Does the test report "Private or internal IP"?**
No, it reports "Transport error", the result also used for DNS, TLS handshake and connection failures. "Private or internal IP" is for a URL whose host is itself a private or internal IP, an IPv6 address or `localhost`.

**5. What does the test's round-trip time cover?**
A single test request, timed by Anthropic on a fresh connection, so the connection handshake is part of the figure.